**`get_me`, `get_granted_scopes`, and `search_people`**

`get_me`, a read tool of the local Microsoft 365 connector in Claude Desktop, returns the signed-in user's own profile. `get_granted_scopes` lists the scopes, meaning Microsoft Graph permissions, that Microsoft Entra grants the connector for that signed-in user. `search_people` searches for people by name or email address and returns their contact details; it needs the `People.Read` scope, which isn't in the connector's standard read set.